**Returning custom tool output, including failures**

*What shape does a custom tool's result take in Claude Managed Agents? And if my Python function throws or returns nothing?*

Reply with a `user.custom_tool_result` event whose `custom_tool_use_id` is the ID of the `agent.custom_tool_use` event. The output goes in `content` as a text block, with an `is_error` flag alongside. Anthropic's Python reference loop (Python 3.11+, `anthropic` 2.19.0+) catches an exception and reports it as text with `is_error` true, and swaps empty text for "(no output)".

```python
is_error = False
try:
    text = await call_tool(call.name, call.input)
except Exception as error:
    text, is_error = f"Tool failed: {error}", True
event = {
    "type": "user.custom_tool_result",
    "custom_tool_use_id": call.id,
    "content": [{"type": "text", "text": text or "(no output)"}],
    "is_error": is_error,
}
```

`call_tool` is your own async dispatcher. Post the event with `sessions.events.send(session.id, events=[event])` on the async client's `beta.sessions`.